So that `startCloudRecording()` is never attempted without a passing check, the Windows Video SDK example in the partner-built Zoom plugin (in Anthropic's `knowledge-work-plugins` repository) runs a guard first. The guard obtains the recording helper and asks the SDK whether recording can begin:

```cpp
bool RecordingManager::CanStartRecording() {
    m_recordingHelper = m_sdk->getRecordingHelper();
    if (!m_recordingHelper) {
        std::cout << "Recording helper not available" << std::endl;
        return false;
    }
    
    ZoomVideoSDKErrors err = m_recordingHelper->canStartRecording();
    if (err == ZoomVideoSDKErrors_Success) {
        return true;
    }
    
    std::cout << "Cannot start recording: " << err << std::endl;
    return false;
}
```

A false result makes the caller, `RecordingManager::StartRecording()`, return false right away.